Kenji administers the CRM, the customer relationship management system, at a company that sells to hospitals. A sales rep wants to link a healthcare account intelligence product to Claude, and Kenji wants to know whether the link could change records, send mail, or move meetings. The product is Revealed, and its connector for Claude is read-only. It surfaces account and signal data from Revealed into Claude. Nothing travels the other way, because the connector never writes back to Revealed. It also never touches the user's CRM, email, or calendar. For Kenji, this means that the rep can read Revealed's information about accounts and their change signals inside Claude, while any CRM update, email, or calendar invitation has to be made some other way than through the Revealed connector.